Create Plugin Version (`POST /v1/organizations/plugins/{plugin_id}/versions`) has a rate limit of 60 requests per minute per organization. The allowance does not belong to this endpoint alone: every Claude Plugins API request that creates, changes, or deletes something counts against the same 60. The Plugins API serves Claude Enterprise organizations only, and not those with HIPAA readiness enabled.